**My Zoom Meeting SDK signatures are already generated on the backend. I assume I should still check who's asking before I hand one out?**

Correct. The security guidelines in the Meeting SDK authorization reference of the Zoom plugin, in Anthropic's knowledge-work-plugins repository, say to validate the user before generating a signature and not to generate one for unauthenticated users. That is one of three paired rules for these JWT (JSON Web Token) signatures. You already follow another: generate signatures server-side and do not expose the SDK Secret, the value that signs the token, in client code. The remaining rule concerns lifetime, which is to use short expiry times and avoid long-lived tokens. The plugin's own example expires a signature 10 seconds after it is generated.